A reader who wants the code itself, in answer to "Where?", opens the deepest tier of the plan, level 3. One step up, a call stack, a schema or a snippet explains "How does that work?" at level 2. Above that, a UI mockup or a state machine responds to "What can someone now do or see?" at level 1. These pairings of question, display form and level number define the tree of claims on a page produced by the html-plan plugin.